**Language codes for speaking prompts in Claude Code**

Twenty codes identify the languages in which a prompt can be spoken: `cs` Czech, `da` Danish, `de` German, `el` Greek, `en` English, `es` Spanish, `fr` French, `hi` Hindi, `id` Indonesian, `it` Italian, `ja` Japanese, `ko` Korean, `nl` Dutch, `no` Norwegian, `pl` Polish, `pt` Portuguese, `ru` Russian, `sv` Swedish, `tr` Turkish, and `uk` Ukrainian. A `language` setting outside this set falls back to English for dictation. Together, these codes make up the supported language list for Claude Code voice dictation.